Fallback on the Claude API, which resends a request to another model after a safety classifier refuses it, has gaps to plan for. One is the ordinary-text decline, where the answer says no in its regular content, and this doesn't trigger fallback. Another involves schemas: a request that uses structured outputs or strict tool use can receive a refusal with no fallback attempt. A second try is therefore not guaranteed for every declined request.